**The Claude GitHub App asks for more permissions than I'd expect from a reviewer. Can Code Review change my code?**

It can't change your code during a review. When Code Review (Claude's GitHub pull request reviewer for Team and Enterprise plans) examines a pull request, its access to the repository is read-only, and it never pushes commits. The wider permissions that you noticed belong to the Claude GitHub App as a whole. Other Claude features share that same app, so its permission set is broader than what a review uses. Keep the two levels separate when you assess the integration: a review only reads the repository, while the installed app holds more.